**Q: The Cookbook's proposal-writing team has an "advisor." Is that just a fourth specialist?**

No. In the Claude Cookbook multiagent recipe for Claude Managed Agents, the coordinator's `multiagent` config (part of the Managed Agents beta) lists three specialist agents and, in addition, one advisor entry that isn't an agent:

```
{"type": "advisor", "model": ...}
```

The entry names a model that the coordinator can consult mid-turn. It has no tools and can't be spawned or messaged. When the coordinator calls its advisor tool, the platform shows that model the conversation so far, and the guidance comes back into the turn. The recipe's coordinator consults the advisor before writing the proposal, to check the case-study picks and the pricing framing against the prospect's priorities.